Prompt checks are the only Inference hooks checks that can see text the Claude app sends with a message, so **Check prompts and tool calls** should stay on alongside file checks (Claude Enterprise beta). Such text includes pasted text, voice text, and plain text or code files that the app reads itself, as it usually does in the unified Claude experience. It gets no file check and can be stored before the AI security server answers. A prompt check might see only part of a long text, or nothing. If the app also uploads a copy, denying that copy might not stop the text.